`anthropic-version`, `anthropic-beta` and `anthropic-workspace-id` are the three optional headers of the Claude API's beta Create Environment endpoint, `POST /v1/environments`. The version and workspace headers each take a string. `anthropic-beta` is an array that states which beta version or versions the request uses. Anthropic's example call sets it to `managed-agents-2026-04-01`:

```bash
curl https://api.anthropic.com/v1/environments \
    -H 'Content-Type: application/json' \
    -H 'anthropic-version: 2026-10-21' \
    -H 'anthropic-beta: managed-agents-2026-04-01' \
    -H "Authorization: Bearer $ANTHROPIC_API_KEY" \
    -d '{"name": "python-data-analysis"}'
```